A property-management assistant has to hand Claude three documents: the house rules written by the app's developer, a landlord's own preferences file, and a letter forwarded from a contractor. The developer's first draft pastes all of them into the system prompt.

On the Claude API, placement follows who controls the file and whether the user expects Claude to trust it. A system message is for a file that the developer alone controls, so the house rules qualify. The landlord expects Claude to follow the preferences file, so it can go in a user message. The contractor's letter is something the landlord wouldn't expect Claude to trust, so it goes only in a `tool_result` block, starting with its first version; stored memory of that sort is treated identically. Moving text out of a running conversation's opening message breaks the preserved-thinking check that earlier history is unchanged.